**`terraform plan` wants to create a workspace that I can already see in my organization. Yesterday's run with the `anthropics/anthropic` provider ended in a server error. Is my state corrupted?**

The likelier explanation is that the create went through but never reached your state, which is Terraform's record of the objects it manages. After a server error or a dropped connection, the Anthropic Terraform provider doesn't retry most creates, because a second attempt could produce a duplicate. The object might therefore exist while Terraform state has no entry for it. An interrupted `terraform apply` can leave the same gap. Since you've confirmed that the workspace exists, import it into state before you apply again.